# Choosing where to put a Claude Code hook

Sam, a freelance web developer, wants three automations in Claude Code: a desktop alert in every project, a formatter that the client's whole team gets, and a personal cleanup script for one repository only. So far Sam has been emailing JSON snippets to teammates.

Hooks, the user-defined commands Claude Code runs at lifecycle points, get their scope from the file they live in:

- The alert goes in `~/.claude/settings.json`, which covers all of Sam's projects and stays local to the machine.
- The formatter goes in `.claude/settings.json`, which covers one project and can be committed so teammates receive it.
- The cleanup script goes in `.claude/settings.local.json`, also single-project but not shared; it is gitignored when Claude Code saves a setting to it.

For hooks that must apply across a whole organization, administrators use managed policy settings, which are admin-controlled.